**Q: Want my plugin's deploy command to use the same settings every run. How?**

Use what the command-development reference in Anthropic's plugin-dev plugin calls a configuration-based command, the Claude Code pattern it recommends for commands that need consistent settings across invocations. The command loads a settings file from the plugin with an `@` file reference and `${CLAUDE_PLUGIN_ROOT}`, the variable that resolves to the plugin directory's absolute path. It can add live context, such as the current git branch, through bash execution with the `!` syntax. In the reference's example, `$1` is the first argument and names the environment:

```markdown
---
description: Deploy using plugin settings
allowed-tools: Read, Bash(*)
---

Load configuration: @${CLAUDE_PLUGIN_ROOT}/deploy-config.json

Deploy to $1 environment using:
1. Configuration settings above
2. Current git branch: !`git branch --show-current`
3. Application version: !`cat package.json | grep version`

Execute deployment and monitor progress.
```